**Q: Headstart + Claude: what results were actually reported?**

Anthropic's customer case study on Headstart, an AI-native software development company, lists three results. Software development ran 10-100x faster with Claude. Claude wrote 90-97% of the code for Headstart's clients. Project timelines dropped from months to weeks. The "up to 100x" in the case study's headline is the top of that 10-100x range. These numbers describe Headstart's own client work as the case study reports it. They aren't tied to a particular model version, although the case study says Headstart went all-in on Claude after Claude 3.5 Sonnet was released.